**Since `left_mouse_down` has nothing to configure, can my driver method drop the `input` parameter's type?**

Keep the usual signature. Four tools in the SDK computer toolset (beta) have no input fields: `screenshot`, `cursor_position`, `left_mouse_down` and `left_mouse_up`. Each of them still has an input type, found with all the others in `@anthropic-ai/sdk/resources/beta` for TypeScript and `anthropic.types.beta` for Python. The `screenshot` method shows the shape in TypeScript:

```typescript
protected override async screenshot(
  ctx: BetaToolsetCallContext,
  input: BetaComputerScreenshotInput
): Promise<BetaScreenshotResult> {
  return { data: await this.display.pngBase64(), mediaType: "image/png" };
}
```

The method accepts `input` and reads nothing from it. In this code, `display` is your own wrapper around whatever controls the desktop.